A nurse considering a move off the floor sees a job that involves reading charts to answer lists of questions, and he wonders what the work is. It is called clinical data abstraction. As Anthropic's Carta Healthcare case study explains, hospitals generate documentation every day, including physician notes, lab results, medication records and surgical reports, and clinical registries need answers that are buried in those records. An abstractor extracts them. Typical questions are whether a surgical patient developed an infection within 30 days, what the patient's BMI was at admission, whether antibiotics were administered within the correct window before incision, and what the door-to-balloon time was. Carta Healthcare uses Claude in its Lighthouse platform to help with this work.